A network engineer learns that Claude is due to start answering questions in Slack next week using the company's data service. That service accepts traffic only from approved IP addresses, and a second tool on the wish list is visible only on the internal network.

Claude Tag, Claude working in Slack channels on Team and Enterprise plans, sets two network conditions. First, every connected service must be reachable from the internet, so the internal-only tool doesn't qualify as it stands. Second, a service that restricts by source IP needs Anthropic's published egress range added to its allowlist. The engineer should look up the range in Claude Tag's network requirements and file the allowlist request right away, because enterprise allowlist changes can take days.